**SSRF prevention for MCP webhook callback URLs**

SSRF prevention in the Model Context Protocol Events extension (SEP-3415, created 2026-10-05, Final) starts with a firm rule: servers MUST validate the callback URLs that webhook subscriptions register. They SHOULD reject any URL whose resolved IP is not globally routable according to the IANA IPv4 and IPv6 Special-Purpose Address Registries, unless explicitly configured to allow it. Illustrative ranges are `127.0.0.0/8`, `10.0.0.0/8`, `172.16.0.0/12`, `192.168.0.0/16`, `169.254.0.0/16`, `::1`, `fc00::/7` and `fe80::/10`. Servers MAY also maintain an allowlist of permitted callback URL patterns.